Claude Code and Claude Cowork show contrasting usage patterns, according to Anthropic's report on May 2026 Cowork sessions. Software developers most often use Claude Code for the key parts of their role: building, debugging and shipping code. Anthropic said developers are much more likely to write code there than in Cowork, and that what they do in Cowork is the connective, communications-focused work surrounding every role, software engineering included.